**Q: Usage totals in the `supplier-quote-request` skill: computed, or read off and retyped?**

They are computed. This skill, part of Anthropic's Claude for Manufacturing plugin, tells Claude to total the usage in code. Four things are each calculated over the data rows: units consumed, the number of purchase orders, the number of receipts, and the window they span.

Each result is then listed in the figures block, defined in the plugin's `shared/computed-figures.md`, together with the filter applied and the as-of date. The skill explains why: "A supplier prices against this number; it is not one to retype." These totals belong to Step 3 of the workflow, where the demand picture for the supplier request is built.